**Pairing session: following one MCP connection through Claude Managed Agents**

*New teammate:* I want our agent to work with Linear. Where do I start?

*Engineer:* Linear offers an MCP server. MCP, the Model Context Protocol, is a standardized way to expose third-party capabilities, and Asana and GitHub are other examples. When you create the agent, declare the server and grant its tools:

```json
{
  "mcp_servers": [
    { "type": "url", "name": "linear", "url": "https://mcp.linear.app/mcp" }
  ],
  "tools": [
    { "type": "mcp_toolset", "mcp_server_name": "linear" }
  ]
}
```

*New teammate:* Can I drop any of those server fields?

*Engineer:* No, all three are required. `type` is `"url"`, `name` is a unique name, and `url` is the server's endpoint, which uses Streamable HTTP transport.

*New teammate:* Why does "linear" appear twice?

*Engineer:* The `mcp_toolset` entry refers to the server through `mcp_server_name`, so it repeats the `name` you chose. The declaration says where the server is, and the toolset grants access to its tools.

*New teammate:* I don't see anywhere to put the token.

*Engineer:* `mcp_servers` has no auth field. OAuth credentials are stored in a vault, which keeps secrets out of an agent definition that gets reused. You attach the vault when you create a session: `{"agent": "agent_abc123", "environment_id": "env_abc123", "vault_ids": ["vlt_abc123"]}`.

*New teammate:* Then the credential is found by the name "linear"?

*Engineer:* It is found by URL. Each vault credential is tied to one MCP server URL, and Anthropic matches it to the server on that basis. The name links the toolset to the server, and the URL links the server to its credential.